**The score went up, but nobody can say why**

Noise, a measurement artifact and a true improvement can all make an eval number rise, and with no behavioral explanation the real improvement is no more likely than the alternatives. For that reason, a developer iterating on a Claude-powered app should be able to point to what moved the number: particular flips visible in the traces, say, or a change in how frequently the tuned mechanism engaged. Increases that lack such an account should be treated with suspicion. Building on them anyway is the hill-climbing mistake of climbing on a gain you can't explain.